A security analyst starts a shift with a backlog. Several alerts need a closer look, a few machines have to be identified, and some open requests are waiting for a response. She already uses Claude and wants to know whether it can reach the security platform her company runs on, which is eSentire Atlas.

The atlasFindings plugin addresses this. It is listed on the Claude marketplace at claude.com/marketplace/plugins/atlasfindings, under the line "Search, investigate, and act on Atlas data." The listing describes three kinds of work across a user's eSentire Atlas environment: investigating findings, querying assets and acting on tickets. Those three match the analyst's backlog of alerts, machines and requests. To get started, she opens the marketplace page and uses the "Add to Claude" link, which opens in a new tab.